**Stopping a response without closing the session (Agent SDK)**

An application built on the Claude Agent SDK may need to cut a response short and redirect Claude, for example when a long essay is no longer wanted. With streaming input, which holds one session open for several messages, the response can be stopped while the session continues. The call goes to whichever object runs the session: a `ClaudeSDKClient` in Python, or in TypeScript the `Query` object that `query()` returns for an async generator `prompt`. Both have a method named `interrupt()` for this.